A lesson-plan generator for teachers gets expert input on the course outline, then spends later turns on small wording fixes where that input is unnecessary. The developer wrote a function to scrub earlier expert results from the history before those turns.

With the advisor tool (beta, Claude Messages API), where an executor model consults an advisor model, the scrubbing is unneeded. A follow-up request may omit the tool from `tools` even though `advisor_tool_result` blocks remain in the messages. The API accepts it and retains those blocks, and the model cannot call the advisor during that request.

Two conditions must hold. No advisor call may still be pending, and the request must keep the `advisor-tool-2026-03-01` beta header, which the API needs in order to accept those history blocks. The header does not cover thinking blocks: removing the tool invalidates any in the history, and the request can get a 400 error.